**`always_ask` and `auto` calls during workflow runs**

`always_ask`, and `auto` when it reaches no determination, pause a tool call for confirmation in Claude Managed Agents (beta). Such a call waits indefinitely without a client answer, so a loop following dynamic workflow runs needs a branch for events whose `evaluated_permission` is `ask`. The branch denies when unattended and never approves everything, which would convert `always_ask` into always allow. In Python, `answer_call` is a function that the client writes:

```python
case "agent.tool_use" | "agent.mcp_tool_use" | "agent.custom_tool_use" if event.evaluated_permission == "ask":
    answer_call(event)  # deny when unattended
```